Coupler.io's listing in the Claude plugin marketplace on claude.com names four tools under its Tools heading. In the order shown, they are `get-data`, `get-schema`, `list-dataflows` and `get-dataflow`. The listing gives only the names, with no description of parameters or output. Coupler.io itself is presented there as a way to connect data from hundreds of data sources and apps for analysis with Claude.